A systems administrator for a university keeps seeing launches stall halfway because a server was short on capacity or a setting was wrong. She wants those problems caught before any service goes out. In the sample `enterprise-devops` plugin, the advanced example of the plugin-structure skill in Anthropic's plugin-dev plugin, the example deployment-orchestrator agent handles this in its Validation phase, which comes before execution:

```markdown
2. **Validation Phase**
   - Verify environment readiness
   - Check resource availability
   - Validate configurations
   - Run pre-deployment tests
```

Validation is the second of the agent's five phases, placed after Planning and before Execution. The agent confirms that the environment is ready, that resources are available and that configurations are valid, and it runs pre-deployment tests. Her two recurring problems, capacity and settings, match the second and third steps.